Stall assignments at a Saturday farmers' market are handled by a Python assistant on the Claude API. Its developer counts the chores in the code: send a request with `client.messages.create`, look at `stop_reason` to see whether Claude wants a tool, run that tool, wrap the outcome as a result block, add it to the history, send again. None of that concerns stalls.

The SDK's tool runner, found under the `beta` namespace as `client.beta.messages.tool_runner()`, performs that whole cycle. It calls the API, checks `stop_reason`, runs the tools, appends their results and repeats until the work is done. Error wrapping, result formatting and conversation management also happen inside it. A hand-written loop has to code each of those steps. With the runner, the developer defines each tool as a function, passes the list in `tools`, and calls `.until_done()` to get the final message.